A tool call on Aiko's Model Context Protocol (MCP) server fails with no obvious cause. She has been adding print statements and guessing what the client sent.

Three tabs in the MCP Inspector's TUI client (the Inspector's terminal interface) show the exchange directly. **Protocol** (`p`) holds the JSON-RPC history of requests, responses, and notifications, so Aiko can read the failing request next to its response. **Console** (`o`) shows `stderr` from a connected stdio server process, which is where she looks when running the server locally over stdio. **Network** (`n`) shows HTTP traffic for SSE and Streamable HTTP servers, which helps once the server is deployed behind a URL.

In the Network tab, Server Card and AI Catalog requests are labeled `DISC`, so she can tell them apart from other traffic. Network and Console each appear only for the transports they apply to.